**For a budget spreadsheet, can I just assume prompt caching cuts our Claude API spend by 90 percent?**

Don't plug that in as a flat rate. Prompt caching works by caching and reusing prompt content. When it became available in the Claude API without a beta header on December 17, 2024, Anthropic described it as reducing costs by up to 90 percent and latency by up to 80 percent. Both figures were ceilings, signaled by "up to," and the savings come from content that actually gets reused. The price of a cache read also differs by model, so no single figure holds for all Claude models. Build the spreadsheet from the cache read price of the model you call and the share of your prompts that repeats.